**Q: I've got my own Win32 window up and a Custom UI manager from the Zoom Meeting SDK. How do I get Zoom's video to show inside that window?**

You create a video container, the `ICustomizedVideoContainer` object that hosts SDK-rendered video, inside your window. First read the window's client area with `::GetClientRect`, then pass the window handle and that rectangle to the manager's `CreateVideoContainer`. The Custom UI example in the Zoom plugin, from Anthropic's knowledge-work-plugins repository, shows it like this:

```cpp
RECT rc;
::GetClientRect(hMyWindow, &rc);
err = pCustomUIMgr->CreateVideoContainer(&pVideoContainer, hMyWindow, rc);

pVideoContainer->SetEvent(&myVideoContainerEventListener);
pVideoContainer->Show();
pVideoContainer->SetBkColor(RGB(30, 30, 30)); // Dark background
```

Once the container exists, the example attaches an event listener with `SetEvent`, makes the container visible with `Show()`, and gives it a dark background with `SetBkColor(RGB(30, 30, 30))`.